**Inherited an HTTP client for the Claude API that puts several values in `anthropic-beta`, one of them an old user profiles beta. Is leaving it there harmless?**

It costs you the enforcement data. When the `anthropic-beta` header on a user profile request includes `user-profiles-2026-09-04` or any earlier user profiles beta, the response omits both `enforcement_status` and `enforcement_actions`, the fields that show whether Anthropic has restricted or banned the profile. The same header also makes the `enforcement_status[]` filter on the list endpoint return a `400`, so you can't list profiles with `enforcement_status[]=restricted` or `enforcement_status[]=banned`.

Take that one value out of the header. Don't remove the header wholesale: any other betas in it should stay.